`tags` is an optional string array on `Example`, the eval row type in the hillclimb state schema (v2) used for the claude-api skill's eval reports. Order matters in this array. `tags[0]` is the primary grouping key, which the report UI uses to cluster rows, and it replaces the singular `category` field of schema v1. Any entries after the first act as secondary filters.

```json
"tags": ["math", "multi-step"]
```

Here the row is clustered under `math`, and `multi-step` is available as a filter.